# Recordings, Rate Limits and Return Codes in Zoom Integrations

Anthropic's knowledge-work-plugins repository on GitHub hosts a partner-built Zoom plugin that helps Claude plan, build and debug Zoom integrations. Under the plugin's general skill sits a reference titled "Known Limitations & Quirks", which collects the gotchas that developers commonly meet with Zoom recordings, APIs, SDKs and platforms. Three of its entries describe behavior that a developer can easily misread.

The first concerns very brief recordings. The reference states that a recording shorter than 3-5 seconds will not be saved. The rule covers cloud recordings and local recordings made through the SDK alike, so switching from one kind to the other does not avoid it. A developer who needs to capture a very short session should let the recording run for at least 5 seconds.

Rate limits are the second entry. Zoom's endpoints for creating and updating meetings belong to the "Heavy" class, which has stricter limits. An application can read its remaining quota from the response headers. When a request returns a 429 error, the reference advises exponential backoff, meaning that the client waits progressively longer between retries.

The third entry deals with the number zero. In Zoom SDKs, the enum value 0 often stands for success and not for failure, as the Meeting SDK example shows:

```cpp
// Example: Meeting SDK
SDKERR_SUCCESS = 0  // This is success!
SDKERR_UNKNOWN = 1  // This is an error
```

Error handling that treats every 0 as a fault would report a successful Meeting SDK call as a failed one. The reference therefore tells developers always to check the SDK's enum values before deciding what a returned number means.